Changing which content items a Zoom Rooms digital signage playlist holds, or which rooms it is published to, takes a `PUT` request, and `GET` on the same paths reads them. The playlist itself is updated with `PATCH`, fetched with `GET` and removed with `DELETE`. New playlists are added with `POST` and listed with `GET`. The partner-built Zoom plugin's Rooms reference in anthropics/knowledge-work-plugins places all of this under `/rooms/content/digital_signage/playlists` in the Zoom Rooms Content API.

```
PUT   /rooms/content/digital_signage/playlists/{playlistId}/contents
PUT   /rooms/content/digital_signage/playlists/{playlistId}/rooms
PATCH /rooms/content/digital_signage/playlists/{playlistId}
POST  /rooms/content/digital_signage/playlists
```